**Passing custom data between Zoom session participants**

An application may need its participants to trade signals of its own design, coordinate a session transfer or a waiting room, share real-time collaboration data, or send custom control messages. The partner-built Zoom plugin in Anthropic's knowledge-work-plugins repository lists those four needs in its Linux Video SDK example and assigns them all to one mechanism for custom data exchange inside a single session. That mechanism is the Zoom Video SDK command channel.